Before committing engineering time, a product manager wants a sense of how large the job of wrapping Zoom's Virtual Agent interface would be. According to the Virtual Agent reference in the Zoom plugin, a partner-built Claude plugin, the Zoom Virtual Agent API has 12 endpoint operations spread across 9 path templates. An operation is one HTTP method on one path, and a path template is a URL pattern such as `/km/kbs/{kbId}/articles`. The operations outnumber the templates because some paths accept more than one method.

The operations fall under 2 tags, the labels that group related endpoints. Knowledge Management holds 7 operations for articles and sync requests, and Report holds 5 for engagements, query details, variable details, surveys and transcripts. With those numbers the manager can split the estimate into two pieces of seven and five calls.